# What a customer's token relies on in Linked billing

In Linked billing, a beta feature of the Claude API, each customer connection gives your back end an OAuth access token that bills only that customer's Claude organization and expires within 1 hour. A refresh token, where you have one, obtains new access tokens from `auth.claude.com`. Two settings of the OAuth app stand behind these tokens: the operator service account, which the token counts as, and the default workspace, where its requests run.

## When the operator is replaced

Shortly after you select a different operator, the customer access tokens that you already hold stop billing, and so do requests made as the earlier service account. Your back end has to authenticate as the new account, which must be a member of the app's default workspace.

Refreshing doesn't repair the tokens. Every refresh of a working token is refused with `unauthorized_client`, both after a change and after the operator is archived. A token that was already revoked or expired behaves differently: it gets `invalid_grant` after a change, and either error after an archive.

## When the workspace is replaced

A workspace move can be completed without relinking anyone. Once the new default workspace has reached `auth.claude.com`, you refresh the tokens of customers who have a refresh token. Customers without one approve again with the same scope. Archiving the earlier workspace is optional and comes last, because it revokes that workspace's customer tokens.

If the archive happens too early, stop refreshing the affected customers immediately. Until a new default workspace is chosen, their refreshes get `invalid_grant`. After it is chosen, a refresh ends the connection. Customers who had a refresh token link again once the new workspace is set.